During an architecture review, a solutions architect notices that a pitch-book agent has been divided into several smaller workers. She assumes the purpose is to wall off dangerous input and asks a colleague to confirm.

Her guess misses the main reason. The Pitch Agent managed-agent template in Anthropic's anthropics/financial-services repository uses a task-decomposition split: the job is broken into pieces and given to leaf workers. The template's README says this split is less about untrusted inputs, because the data comes from the CapIQ and Daloopa MCPs. It describes the aim as more about parallelism and artifact isolation. The isolation shows in the tool assignments: of the three leaf workers (`researcher`, `modeler` and `deck-writer`), exactly one holds the `Write` tool.